**Paying for Claude Security**

Claude Security is the capability in Claude that scans codebases for vulnerabilities and follows findings until they are fixed. It is in beta for Enterprise plans. Its pricing has one component, direct token cost, and no platform fee is added on top.

Scans are the most visible consumer of tokens, but they are not the only one. Billed usage also includes writing a project's threat model, which Claude uses to decide what to flag and how to rate it, conversations in the project chat, and the checks that Claude runs to confirm fixes. A team that estimates cost from scans alone leaves these activities out.

Two tools help manage the spending. For control, an organization can set a spend limit that is specific to Claude Security. For tracking, the Usage page in a project's settings reports that project's cost for the month to date and for each day.

Until December 31, 2026, a launch offer changes the order in which eligible Claude Enterprise organizations draw funds. Promotional credits are consumed first, ahead of committed spend or usage credits, and they are held separately from any prepaid usage credits. Once the promotional credits run out, or once the offer ends, usage is charged at direct token cost.

The promotional balance is visible to organization admins in two places. One is Organization Settings > Usage, under **Services**. The other is Organization Settings > Claude Security, under **Spend limit**.